**Q: My tool logged fine a minute ago in the MCP Inspector. I switched the log control to Off and now the same call shows nothing. Bug in my server?**

That silence is correct behavior. On a modern connection (the 2026-07-28 MCP revision), the MCP Inspector's **Logs** tab shows a **Log Level per Request** control. Pick a level and every subsequent request carries it as `_meta["io.modelcontextprotocol/logLevel"]`, which you can see in the request body on the Network tab.

Choosing **Off** omits the `logLevel` key entirely. A modern server must not emit `notifications/message` for a request that didn't opt in, so the tool call produces no logs. Select a level again to get them back. The Inspector repository's test server config `test-servers/configs/logging-modern-http.json` reproduces this locally.